**Headers of Delete User Profile**

`anthropic-version`, `anthropic-beta` and `anthropic-workspace-id` are the three headers listed for the Claude API's Delete User Profile endpoint (`DELETE /v1/user_profiles/{user_profile_id}`, in the beta section of the API reference). All three are marked optional. Their types are as follows:

- `anthropic-version` is a string.
- `anthropic-beta` is an array of `AnthropicBeta` values.
- `anthropic-workspace-id` is a string.